**Before adding a second model, do the free steps**

A developer planning an advisor or orchestrator setup on Claude Platform to save money is reaching for one of the narrower levers. Two steps fit every workload and every Claude model at no cost to quality: remove tokens the request doesn't need, and stop paying the full input price for context that repeats. The second step is prompt caching. It should be enabled ahead of all other levers, and it was usually the biggest one in Anthropic's own measurements, which are directional.